**Q: Parsing `mcp_server_managed_auth_updated`. All `previous_` fields are null on one event. Bad data?**

The data is fine: null `previous_` fields mean the server had no managed authorization settings before the change, which is always the case for a newly added server. The Claude Compliance API records this type in `GET /v1/compliance/activities` when an MCP server's enterprise managed authorization (auto-connect) settings are set, changed or cleared, including when they are supplied while the server is being added or edited.

Read the fields in two groups. Those with a `previous_` prefix describe the settings before the change. Those without the prefix describe the settings after it, and they are null when the server has no managed authorization settings afterwards.